# Briefing: The Zoom Plugin's Web Command Channel Example for Native SDK Developers

**What the file is.** Anthropic's knowledge-work-plugins repository on GitHub contains a Zoom plugin under `partner-built/zoom-plugin`. Among its Video SDK Web examples is `command-channel.md`, which gives complete working code for sending custom commands between participants of a Zoom Video SDK session in the browser.

**What native developers already know.** In the Linux and Windows SDKs, `sendCommand(user, msg)` sends to one participant. A broadcast is `sendCommand(nullptr, msg)` on Linux and `sendCommand(NULL, msg)` on Windows. Incoming commands arrive through the `onCommandReceived` callback. On Web, the counterpart to that callback is an event named `command-channel-message`.

**How the Web example starts up.** It imports `ZoomVideo` from `@zoom/videosdk` and creates a client with `ZoomVideo.createClient()`. Inside its setup function it then proceeds in a fixed order:

```javascript
await client.init('en-US', 'Global', { patchJsMedia: true });
await client.join(topic, jwt, userName);
const cmdClient = client.getCommandClient();
client.on('command-channel-status', (status) => { /* ... */ });
client.on('command-channel-message', (payload) => { /* ... */ });
```

Initialization comes first, joining second, activation of the channel third, and the two listeners last.

**How messages are shaped.** Outgoing commands are built with `JSON.stringify({ type, data })`. Incoming ones are read by passing `payload.text` to `JSON.parse` inside a try/catch, and the catch branch logs the raw text instead of failing. Parsed commands go to a `handleCommand` function whose switch statement dispatches on `data.type`. The example includes cases for `'ping'` and `'transfer'`, plus a default case that logs `'Unknown command type:'` followed by the type it did not recognize.